**Briefing: What J.Crew and Anthropic Said About Style Advisor**

**Subject.** Style Advisor is an AI stylist on JCrew.com that J.Crew built with Claude and launched on November 12, 2026.

**The problem it addresses.** Shopping online normally means finding products singly. Someone who settles on a sweater still has to search separately for pants and shoes that match, and J.Crew launched Style Advisor to change that.

**J.Crew's position.** Libby Wadle, Chief Executive Officer of J.Crew Group, said that J.Crew is challenging the traditional model of online shopping, "moving beyond individual product searches toward a more connected and inspiration-led experience." On the collaboration, she said: "Through our work with Anthropic, we're bringing decades of J.Crew styling, merchandising and creative expertise together to help shape what's next for customer behavior."

**Anthropic's position.** Paul Smith, Chief Commercial Officer of Anthropic, spoke about how J.Crew's team divided the work among models. By his account, the team "used a frontier model to build the experience and faster, more efficient models to run it, so customers get quick answers that stay true to the brand's styling."

**Plans stated at launch.** As of November 12, 2026, J.Crew intended two kinds of change over time. One was to make Style Advisor more personal by tailoring suggestions to each customer's preferences and past purchases. The other was to extend it to more markets and product lines. Both were plans for later and were not features of the launch version.